**Pairing session: drafting long reports with a Claude batch in Java**

Tomás wanted Claude to draft several very long reports overnight. He had chosen the Message Batches API, which handles requests asynchronously at 50% of standard prices, and he asked Mei how to raise the output limit in the Java SDK.

Mei named the beta, `output-300k-2026-03-24`. For batches on supported models, she said, it moves the ceiling on `max_tokens` up to 300,000. Then she asked which model he had configured.

"Claude Sonnet 5.6," he said.

That would not work, she told him, and switching to Claude Opus 5.6 would not help, because neither model supports this beta. He made the model a variable, `supportedModel`, to be filled with one that does.

His first instinct was to enable the beta beside `.maxTokens(...)`, inside `Request.Params`. Mei moved the call outward: `.addBeta(...)` is made on the `BatchCreateParams` builder that wraps all the requests. She also changed the client to the beta path and the variable's type to the prefixed result class.

```java
import com.anthropic.models.beta.messages.batches.BatchCreateParams;

BetaMessageBatch batch = client.beta().messages().batches().create(BatchCreateParams.builder()
    .addBeta("output-300k-2026-03-24")
    .addRequest(BatchCreateParams.Request.builder()
        .customId("report-1")
        .params(BatchCreateParams.Request.Params.builder()
            .model(supportedModel)
            .maxTokens(300000L)
            .addUserMessage("Draft the full annual report")
            .build())
        .build())
    .build());
```

Tomás asked why `MessageBatch` had become `BetaMessageBatch` while `BatchCreateParams` looked untouched. Mei pointed at the import: the params class has the same name but comes from the beta package, whereas result classes are renamed. When he wrote the code to read results, she added, the per-request type would be `BetaMessageBatchIndividualResponse`.